**My terminal handles clickable links fine in other tools, but most links in Claude Code aren't clickable. Oddly, the PR badge at the bottom is. What's going on?**

Claude Code probably hasn't auto-detected that your terminal supports OSC 8 hyperlinks, the clickable kind. While the `FORCE_HYPERLINK` environment variable is unset, most hyperlinks are enabled only after Claude Code detects terminal support. Two items are exceptions that appear as links regardless of detection: the PR or merge request badge in the footer, and long sign-in URLs. That accounts for the working badge.

If your terminal does support OSC 8, turn the rest on by setting the variable to `1`:

```bash
export FORCE_HYPERLINK=1
claude
```